A magazine editor runs her issue on a board with columns. She wants to add a fact-checking column between drafting and layout, then slide an article into it.

In the Asana REST API these columns are sections, documented in the asana-api skill's reference in anthropics/claude-tag-plugins. `GET /projects/{project_gid}/sections` lists them in board/list order. `POST /projects/{project_gid}/sections` creates one from `name`, with optional `insert_before` or `insert_after` for placement. An existing section at `/sections/{section_gid}` supports `GET`, `PUT` to rename and `DELETE` to remove. `POST /sections/{section_gid}/addTask` moves a task into the section, taking `task` and optional `insert_before`/`insert_after`.

```
POST /projects/PROJECT_GID/sections
{"data": {"name": "Fact-check", "insert_after": "SECTION_GID"}}

POST /sections/NEW_SECTION_GID/addTask
{"data": {"task": "TASK_GID"}}
```